To show who is in a Zoom Video SDK session from a Flutter app, fetch the users present at session join and draw both the local preview and the tiles for remote participants. Each `onUserJoin` and `onUserLeave` event should then trigger a refresh of the participant list followed by a rerender. The Zoom plugin in Anthropic's knowledge-work-plugins GitHub repository, a partner-built plugin, calls this its remote media rendering pattern.